**Q: Since Zoom's Component View is Promise-based, I figured the Zoom plugin's examples await every call, including fetching participants and checking who's host. True?**

Not for those calls. Zoom Meeting SDK Web Component View does use a Promise-based API, but the examples in the partner-built Zoom plugin's Component View skill (anthropics/knowledge-work-plugins) call the three user information methods without `await`. `client.getCurrentUser()` gets the current user, `client.getParticipantsList()` gets all participants, and `client.isHost()` checks whether the user is the host.

```javascript
const currentUser = client.getCurrentUser();
const participants = client.getParticipantsList();
const isHost = client.isHost();
```

By contrast, the same skill awaits methods such as `client.join()` and `client.mute(true)`.